**`content` on `system.message`, shown in Python**

`content` (`Content` in C# and Go) is the list of text items inside a `system.message` event, which gives an agent in Claude Managed Agents (beta) system-level context on a supported model. The list takes no fewer than 1 and no more than 1,000 items. This Python SDK call sends a single item:

```python
client.beta.sessions.events.send(
    session.id,
    events=[
        {
            "type": "system.message",
            "content": [
                {
                    "type": "text",
                    "text": "The user's current timezone is America/New_York.",
                },
            ],
        },
    ],
)
```